**Q: For a Server-to-Server OAuth app, my understanding is that the Zoom token request uses Basic auth with client ID and secret and sends no body. Does the Zoom plugin's example match that?**

A: It does. The `getAccessToken` helper in the Zoom plugin's "User and Meeting Creation Chain" use case (Anthropic's knowledge-work-plugins repository) POSTs a null body to `https://zoom.us/oauth/token`, with `grant_type=account_credentials` and the account ID in the query string. The `Authorization: Basic` header holds base64-encoded `ZOOM_CLIENT_ID:ZOOM_CLIENT_SECRET`, and the token is read from `access_token` in the response:

```javascript
const credentials = Buffer.from(
  `${process.env.ZOOM_CLIENT_ID}:${process.env.ZOOM_CLIENT_SECRET}`
).toString('base64');

const response = await axios.post(
  `https://zoom.us/oauth/token?grant_type=account_credentials&account_id=${process.env.ZOOM_ACCOUNT_ID}`,
  null,
  { headers: { 'Authorization': `Basic ${credentials}` } }
);

return response.data.access_token;
```